# Code review: prompt assembly for a Python agent on the Claude API

The change under review builds the arguments for `messages.create()`. The names `CORE`, `TOOLS_BY_MODE` and `SUMMARY_PROMPT` belong to the application.

```python
system = f"Date: {datetime.now()}. Mode: {mode}. User: {user_name}.\n{CORE}"
tools = TOOLS_BY_MODE[mode]

# Summarization call
summary_request = {"model": model, "system": SUMMARY_PROMPT, "messages": history}
```

Prompt caching matches the exact prefix of the rendered prompt (`tools`, then `system`, then `messages`), and all three statements disturb that prefix.

**Comment 1: the system prompt is not frozen.** Date, mode and user name sit near the front of the prefix, so a change in any of them invalidates everything downstream. Send `CORE` unchanged and deliver the dynamic values later in `messages`. Use a `{"role": "system", ...}` message on models and platforms that support mid-conversation system messages, such as Claude Opus 5.5, and text in a user message elsewhere, such as Claude Sonnet 5. A message added at turn 5 invalidates nothing before turn 5.

**Comment 2: tools vary by mode.** Tools occupy position 0, so each mode switch discards the entire cache. Keep one tool list, sorted by name. Represent the mode as message content, or through a tool that records the mode transition.

**Comment 3: the fork rebuilds the prefix.** The summarization call is a fork, a side computation made as a separate API call. It omits the tools and replaces the system prompt, so it misses the parent's cache entirely. Copy `system`, `tools` and `model` verbatim and put the new instruction last.

```python
summary_request = {
    "model": parent["model"],
    "tools": parent["tools"],
    "system": parent["system"],
    "messages": parent["messages"] + [{"role": "user", "content": SUMMARY_PROMPT}],
}
```